Restream's listing in the Claude marketplace describes the plugin as "an AI-powered streaming agent that gets you live everywhere with less clicking." That phrase follows an invitation to "Make Restream a native part of your AI workflow." Both statements are the listing's own characterization of the plugin, which schedules, broadcasts and manages live streams from Claude across 30+ platforms.